**Content scan limit on unpacked size (Plugins API)**

The content scan in the Plugins API for Claude Enterprise organizations compares two sizes for a plugin version: the total size of its files once unpacked, and the size of the archive that Anthropic stores for it. When the first is more than 50 times the second, the scan refuses the version. Anthropic can change that ratio. With content scanning on, the upload gets a `400` whose `message` says the files are too repetitive. The culprit is frequently a log or a data file, which you should shorten or take out.